Three Claude Code changes headlined Anthropic's weekly roundup for mid-December 2026. Two were for developers: selecting text and opening links from the keyboard in fullscreen mode, and restoring older messages in VS Code. The third was for admins, who gained a way to set up company sign-in through an LLM gateway that their organization runs. The changelog entry announcing them carries the date Dec 19, 2026, and the title "Also shipped this week: December 14–18."